**Briefing: where to look when implementing Zoom Auto Dialer calls**

**Subject.** The file `references/auto-dialer.md` belongs to the rest-api skill of the Zoom plugin, a partner-built Claude plugin in the GitHub repository anthropics/knowledge-work-plugins. It inventories the endpoints of the Zoom Auto Dialer API and mirrors the official Zoom API Hub OpenAPI document for that product area. The file directs different questions to different places.

**For methods and paths,** use the file itself. It states that its purpose is endpoint discovery and inventory. A developer who wants to change a call list, for example, finds this entry, whose operation ID (the name of that method and path) is `UpdateCallList`:

```
PATCH /dialer/call-lists/{callListId}
```

**For orchestration patterns,** use the skill's `examples/` directory, which the file refers to as `../examples/`. The file adds a limit: the examples are for patterns, "not as the canonical source of path names."

**For scopes,** use the Zoom API Hub. A scope is a named permission that an operation requires. The file says that scope names "are defined per operation and frequently use granular scope names," and it tells implementers to check the API Hub operation page for the exact scopes before implementation. Its own endpoint tables have four columns (Method, Endpoint, Summary and Operation ID), and none of them lists scopes.

**For authentication details,** the file links to `authentication.md` in the same `references/` directory.